**Repository checklist for a Go project that uses Claude Managed Agents**

Go through these items before sharing the project with other developers. They cover credentials for the Anthropic Go SDK and the split of work between the Anthropic CLI (`ant`) and the application.

1. **No API key is written into the code.** For local development, the client should be constructed with no arguments:

   ```go
   client := anthropic.NewClient()
   ```

   Built this way, it resolves credentials from the environment. Any of three things can supply them: the `ANTHROPIC_API_KEY` variable, the `ANTHROPIC_AUTH_TOKEN` variable, or a profile created with `ant auth login`.

2. **Each use of `option.WithAPIKey` has a reason.** The explicit form exists for the case where a specific key has to be injected, and only for that case:

   ```go
   client := anthropic.NewClient(option.WithAPIKey("your-api-key"))
   ```

   Where no such requirement applies, switch back to the form in item 1.

3. **Agent and environment definitions are files under version control.** This is the recommended way to define them. The command `ant apply` syncs those files to the platform.

4. **In-code creation appears only where it is needed.** Calls such as `client.Beta.Agents.New` and `client.Beta.Environments.New` are for projects that must provision these resources programmatically.

5. **Ownership is clear.** In the recommended setup, the control plane (creating and updating agents and environments) is the CLI's job. The data plane is the application's job: the Go code takes the stored agent ID and runs sessions with it through `client.Beta.Sessions.New`.